**My deals rarely come down to one buyer. There are usually several people with a say, and they don't always see things the same way. Does the Humantic AI plugin for Claude handle that?**

It has a skill for this called `buying-committee`. As the Claude marketplace listing for the Humantic AI plugin describes it, the skill maps and manages the group of people who decide on a deal. It covers how each person thinks, where they will agree and where they will clash, and who to approach in what order. It also covers how to equip a champion and who is missing. The plugin is made by Humantic AI, Inc.